Priya's internal tool fetches a team's entire roster and loops through it just to find one engineer. She also needs to edit that engineer's entry now and take him off the team when he transfers next month.

The loop is unnecessary, because the Anthropic Python SDK addresses a single workspace member directly through the beta resource `client.beta.organization.workspaces.members`.

```python
members = client.beta.organization.workspaces.members
members.retrieve(user_id, workspace_id=workspace_id)
members.update(user_id, workspace_id=workspace_id, **params)  # params: request fields
members.remove(user_id, workspace_id=workspace_id)
```

All three calls use the path /v1/organizations/workspaces/{workspace_id}/members/{user_id}: `retrieve` with GET, `update` with POST and `remove` with DELETE. The first two return a `BetaWorkspaceMember`, whereas `remove` returns `MemberRemoveResponse`. In each signature the user ID is positional and `workspace_id` has to be given by keyword.